Anthropic's Code Modernization Playbook includes an example Claude Code prompt for platform modernization, its term for transforming legacy platforms into modern, scalable architectures. The prompt comes from the playbook's sample scenario about a retail chain and reads:

```
Convert the batch job in /inventory/daily_reconciliation to a serverless function written in Python3
```

It names the location of the existing job, the target form and the target language.